A hobbyist wrote a small tool server as a Python file on her own machine, and it needs a key and a debug setting to start. She wants to run her test questions against it.

The evaluation harness in Anthropic's mcp-builder skill handles this with the stdio transport, where the script launches the MCP server itself. The `-c` flag gives the command that runs the server and `-a` gives that command's arguments. Environment variables go in as `-e KEY=VALUE`, repeated once per variable:

```bash
python scripts/evaluation.py \
  -t stdio \
  -c python \
  -a my_mcp_server.py \
  -e API_KEY=abc123 \
  -e DEBUG=true \
  evaluation.xml
```

A server that needs no variables uses the same command without the `-e` lines. She does not start the server manually.